The Lifesight connector for Claude includes nine tools for measurement and reporting among its 22. Two carry MMM, short for Marketing Mix Modeling, in their names: `get_mmm_report` and `list_mmm_models`. The other seven are `get_attribution_report`, `compare_channel_measurements`, `get_channel_saturation_curves`, `get_geo_experiments`, `get_creative_performance`, `detect_spend_anomalies` and `get_data_source_health`. Lifesight is a marketing measurement platform, and the connector links Claude to the user's workspace there.